Claude Code can run on a schedule to automate work that repeats. Examples include morning PR reviews, overnight analysis of CI failures, weekly dependency audits, and syncing docs after PRs merge. Three options are available: cloud scheduled tasks, which run in the cloud; Desktop scheduled tasks, which run on your machine; and the `/loop` command, which repeats a prompt within a CLI session.